**Review notes: an IAM cleanup for a project that uses Claude Models on Google Cloud (Anthropic managed)**

The change under review touches a Google Cloud project that calls Claude Models on Google Cloud (Anthropic managed). It adds a binding for an application that only sends messages, and its description also proposes deleting "role grants nobody recognizes" on a service agent. The proposed binding is this gcloud command:

```bash
gcloud projects add-iam-policy-binding my-project-id \
  --member="serviceAccount:my-app@my-project-id.iam.gserviceaccount.com" \
  --role="roles/claude.admin"
```

**Comment 1: the scope of the binding is right.** The product's three predefined roles, `roles/claude.viewer`, `roles/claude.user`, and `roles/claude.admin`, are granted on the project, which is what this command does.

**Comment 2: the role is larger than the job.** Claude Admin would work, because it contains everything Claude User allows. What it adds is the set of permissions checked on the Anthropic organization, and organization-level routes affect the organization as a whole instead of one workspace. An application that sends messages uses none of that. Claude Viewer would be too small, since its `get` and `list` permissions only read workspace resources. Please change the last line so the command reads:

```bash
gcloud projects add-iam-policy-binding my-project-id \
  --member="serviceAccount:my-app@my-project-id.iam.gserviceaccount.com" \
  --role="roles/claude.user"
```

**Comment 3 (blocking): check which service agent those grants belong to.** One service agent is created for the project when `claude.googleapis.com` is enabled. Stripping that agent's role grants breaks Claude Models on Google Cloud (Anthropic managed) for the project. Exclude its grants from the cleanup before this merges.